**Q: We cover both household names and obscure companies. Does the S&P Global skill's equity research tear sheet describe them the same way?**

It treats them differently. In the Business Description of the Equity Research Tear Sheet, the S&P Global tear-sheet skill (anthropics/financial-services) tells Claude to assume that analysts already know the basic business of well-known, widely covered companies. It should lead with what is changing, such as strategic pivots, portfolio reshaping and new growth vectors, instead of a Wikipedia-style overview. The skill's Fortune 500 example skips "provides financial data to institutions" in favor of: "Reshaping its portfolio toward higher-margin data and analytics businesses, with a pending Mobility spin-off and aggressive AI investment through its Kensho subsidiary."

For lesser-known companies, a brief "what they do" sentence is appropriate before turning to the thesis-relevant dynamics.